Halfway through creating a workspace in the Claude Console, the developer of an invoice-sorting service meets a question about the product's end users. She is setting up Enterprise Frontier Safeguards (EFS) for her customers on Claude Platform and is tempted to pick whichever answer moves the form along.

The answer should come from a defined test, the one Anthropic gives under Promptable and non-promptable offerings. She applies that test to her product and responds accordingly.

Choosing **No** adds a step. She must either select a user profile that represents her whole application or allow setup to create one, and this passes her answer on to Anthropic. The profile matters afterward: test requests should wait until Anthropic approves a first user profile, and using one profile for the whole application is one of the two ways to obtain that approval.